Four dimensions on a bracket are open to change, and the design lead plans to try many values of each. She has not multiplied out the combinations, and she also wants to know afterward which combinations broke the model.

Claude for Manufacturing's `design-space-explore` skill, which generates CAD variants by changing parameters on an open model, shows the resulting variant count before it runs a single one, and then waits for a yes. The reason is that a live CAD connection makes 3,000 variants as easily as 30, so the lead sees the size of the batch while she can still decline it.

Failures are kept. Every variant, including those that failed to regenerate, comes out in the shape read by `trade-study-report`, the plugin's skill for ranking design options.